**The incident raise workflow**

The temporary incident raise is a four-step workflow built on the Spend Limits API for Claude Enterprise:

1. Read the member's current cap and record it.
2. Raise the cap.
3. If the responder needs broader access, add them to a pre-provisioned incident-responders group.
4. When the incident system marks the incident closed, undo both the cap change and the group membership.

Gate the raise on your incident management system, so that it happens only in connection with an open incident.